A shipping coordinator has not yet confirmed whether any of three suspect work orders went out, though the buyer's orders were due days ago. Her instinct is to say nothing until she knows.

Anthropic's Claude for Manufacturing plugin handles this in its `ncr-writeup` skill. If the customer locations on a nonconformance report (NCR) are unchecked and shipment is plausible (orders for the suspect parts promised before today, a customer named on the NCR), an escape of bad parts to the customer is possible, not ruled out. Claude is told to set `escape_possible`, leave `escape_detected_at` null, draft the notification marked conditional on the shipment check, and name that check as an action with an owner to fill. The skill's example reads: "Confirm whether any of WO-88412/413/414 shipped on Example Hydraulics's 7 and 19 Sep orders." It warns that saying nothing because nothing was verified is how the clock runs out.